Within 2 business days is the window Anthropic gives for delivering an event that records its personnel reading a customer's retained Claude Code or Messages API content. Only human access produces such an event, since automated processing is not covered. Both the delivery window and the limit to access by people belong to the feature Anthropic calls Access Transparency.